**Gusto blockers do not end payroll preparation**

An owner whose Gusto account has obstacles to running payroll still receives a built and validated run sheet, accompanied by a list of those obstacles. Every item is explained in ordinary language, covering its meaning, the person who resolves it and the place where it gets resolved. The obstacles change the route the work takes and are not counted as a failure. Anthropic's payroll-prep skill, in the small-business plugin, has Claude find them first, ahead of any assembly, by calling `list_payroll_blockers`.